Top placement of long-form data is one of the long context prompting techniques for the Claude API, meant for inputs of 20k+ tokens. It means that long documents sit near the start of the prompt, above the query, the instructions and the examples. This order improves performance across all Claude models, including Claude 4.6 and later models and Claude Haiku 4.5. In tests, a query placed at the end raised response quality by up to 30 percent, especially when the input was complex and made of multiple documents.